With no tests, golden answers or rubric available, a team can still ship part of its Claude API cost plan. Quality-neutral changes, called free wins, go in with cost as the only metric, and a person compares a few real answers from before and after. Lowering effort, tightening budgets or switching models is different: such tradeoffs remain proposals, however good those few answers look. The informal review is a spot-check, and it gates free wins only.